**Glossary: the vocabulary of launching a Linked billing app**

Linked billing is in beta on the Claude API, as part of Claude Platform OAuth. The statuses below appear on the OAuth apps page of the Claude Console (https://platform.claude.com/customers/oauth-apps).

**Linked billing app.** An app that customers link their organizations to, so that the requests the developer bills to an organization are charged to it. A new app is tried out by named test users first. The developer then proves the app's domain and publishes it, and Anthropic reviews it.

**Testing.** The status of an app that its developer hasn't published.

**In review.** Anthropic is examining either the app itself or a change to it.

**Not approved.** Anthropic's review of the app, or of a change to it, has ended without approval.

**Active.** The app is live, and any eligible customer can link an organization to it. No other status in this list means that the app has gone live.

**Invoiced billing.** An arrangement in which Anthropic invoices an organization for its API usage. An app owned by such an organization skips Anthropic's review.

**Test users.** The list of people allowed to link before launch. It has room for up to 10 people, and every app keeps a separate one, so a place on one app's list gives no access to another app.

**Who can link.** The setting that controls who may connect. It reads **Test users only** until the app is live, and the developer can't change it during that time.

**`access_denied`.** What the app receives when a person who isn't on the **Test users** list is turned away by the approval page and then goes back to the app.